**Q: Why does reg-gap-analysis care so much whether we build AI or just use it?**

The skill's reason is that many AI regimes impose different obligations on the entity that develops or provides an AI system (the builder) than on the entity that deploys or uses it (the deployer). The point arises in Step 1 of the workflow, "Scope the regulation", in the ai-governance-legal plugin from anthropics/claude-for-legal. That step asks three questions before any comparison: "Does it apply?", "When?" and "What's actually new?" Under the first, the skill says "Builder/deployer matters a lot here" and tells Claude to research which role the company occupies under each regime's definitions.